Setup and runtime are separate phases in a well-built Claude Managed Agents application. The setup phase happens once and yields a persisted agent whose ID gets saved. The runtime phase happens on every run and starts a session pointing at that saved ID, for instance `agent: "agent_abc123"`. The calls are `agents.create()` for setup and `sessions.create()` for runtime, always in that order, because no session can start without an existing agent's ID. Putting `agents.create()` at the top of the hot path, in place of reusing `agent_id`, accumulates orphaned agents.